The interest groups of the Model Context Protocol (MCP) project are Agents, Authorization, Enterprise, Financial Services, Scientific Computing, Security, and Tool Annotations. An interest group is the kind of MCP group that identifies and discusses a problem, in contrast to a working group, which builds a concrete solution. All seven are led by Facilitators and make non-binding decisions by rough consensus.